A freelance web developer has heard that Anthropic publishes a sample mail app and wants the code on his machine with its packages in place. He started by copying individual files out of a browser tab, then realized that he was missing most of the project.

The proper route to Anthropic's Email Agent Demo, a demonstration email client powered by Claude and the Claude Code SDK, is to clone the whole demos repository, move into the `email-agent` folder and install the dependencies there:

```bash
git clone https://github.com/anthropics/sdk-demos.git
cd sdk-demos/email-agent
bun install
# or npm install
```

`bun install` uses the Bun runtime; `npm install` is the alternative for someone working with Node.js 18+. He should do this on his personal machine, since the demo is for local development only and should not be deployed to production.